A freelance web developer scaffolds client projects with `npx` tools and `npm run` scripts all day. His global install of Claude Code prints `Error: claude native binary not installed.`, and `npm --version` shows a 12.0 release. He is ready to change his npm config so that Claude Code's skipped postinstall step can place the binary.

One step comes first. On npm 12.0.x, project installs started by an `npx` tool or an `npm run` script can fail with `EALLOWSCRIPTS` once the `allow-scripts` setting is saved. He updates npm to 12.1 or later, for example:

```bash
npm install -g npm@latest
```

Only then does he add `@anthropic-ai/claude-code` to `allow-scripts` in his user npm config, keeping any packages already listed, and reinstall Claude Code. If the npm update fails with `EACCES`, he switches to the native installer and does not retry with `sudo`.